Switching models partway through a conversation, altering the tool list, adjusting a request setting and rewriting an earlier message share one risk on the Claude API: any of them can restart the prompt cache. Two habits guard against this. One is a configuration that stays the same from call to call. The other is an append-only history, in which the conversation only grows and nothing previously sent gets edited.